**Q: How many of our own selling points belong on a battlecard made with the competitive-brief skill, and how much detail does each need?**

The "Our Differentiators" section of the battlecard, as defined by the competitive-brief skill in Anthropic's marketing plugin, lists 3-5 specific ways that your product or approach is different. Each entry has three parts: the differentiator itself, why it matters to the customer, and proof. Naming a difference is therefore only the first third of an entry. This section sits on a one-page competitor reference meant for sales and marketing teams, after the sections on the competitor's strengths and weaknesses and before the objection-handling table.